Raw data types, platform definitions, and structures and enums each have their own core header in the Zoom Video SDK for Windows. The mapping is given in the Windows API reference of the partner-built Zoom plugin in anthropics/knowledge-work-plugins. For raw data types the file is `zoom_sdk_raw_data_def.h`, for platform definitions it is `zoom_video_sdk_platform.h`, and for structures and enums it is `zoom_video_sdk_def.h`.

```cpp
#include "zoom_sdk_raw_data_def.h"
#include "zoom_video_sdk_platform.h"
#include "zoom_video_sdk_def.h"
```